**What happens to an MCP resource you mention in Claude Code**

MCP resources are content that a Model Context Protocol server exposes, and Claude Code fetches one automatically when you reference it with an @ mention, then includes it as an attachment. The exception is `claude -p`, where the mention stays plain text. A resource can hold any type of content its server provides, including text, JSON, and structured data. Claude Code also automatically supplies tools for listing and reading resources when servers support them.